When Claude, working in a Slack channel, calls `billing.example.com` over HTTPS with a command like `curl`, the authentication gets added to the request for it. What is added is one of two things: the stored secret, or an access token obtained with that secret. Claude Tag does this, and permits the call, when a Claude Tag Bundle attached to the channel has a credential for that host. Claude Enterprise organizations manage these credentials with the beta Claude Tag API.